Input validation is one of the security topics in the best practices reference of Anthropic's mcp-builder skill (anthropics/skills repository), which gives MCP servers five practices. File paths are to be sanitized to prevent directory traversal. URLs and external identifiers are to be validated. Parameter sizes and ranges are to be checked. System calls are to be protected from command injection. All inputs are to go through schema validation, for which the reference names Pydantic/Zod.